**A letter to a new teammate on who reads what**

Welcome. Before your first hill-climb on our Claude-powered app, here is how the eval cases are divided and why.

Each round, an analyzer reads transcripts and proposes a change, and by design it fixes the cases in front of it. We therefore use two groups by default. *Train* is what the analyzer reads. *Test* is every remaining case: it is scored in each round next to train, the analyzer never opens it, and its score both selects the winning round and serves as the headline.

You will be tempted to fill train with the lowest-scoring baseline cases, since failures are what the analyzer learns from. Please don't. We draw at random, stratified by `tags[0]` (each case's first tag), and we size train so that it contains somewhere from a handful to a couple dozen failures. Inside that random sample the analyzer may concentrate on failures as much as it likes.

A train group chosen for low scores goes wrong in two ways. The analyzer sees only pathological cases and tunes the app for the tail. Those same cases also regress toward the mean when re-run, whether or not anything improved. The result is recognizable: train shows a healthy gain and test does not move.

You may notice that test influences which round we keep. With roughly 150 or more cases, and a need for a final number untouched by round selection, a third *validation* slice can pick the winner each round while test waits until the end. That structure is optional, and for most evals its bookkeeping costs more than it returns.